A Python application that wants Claude Opus 5.6 to summarize its conversation so far passes the history, a token limit of 16,000, the beta name and a summarize instruction in one call. The SDK method is `client.beta.messages.create`, and the feature is the Claude API's on-demand compaction beta. `BetaMessageParam` from `anthropic.types.beta` types the messages.

```python
import anthropic
from anthropic.types.beta import BetaMessageParam

client = anthropic.Anthropic()

def summarize(history: list[BetaMessageParam]):
    return client.beta.messages.create(
        model="claude-opus-5-6",
        max_tokens=16000,
        betas=["compact-2026-09-04"],
        messages=history,
        compaction={"type": "summarize"},
    )
```